Before anyone at a regional theatre had signed in to the new seating-chart tool, its developer peeked at the proxy log, saw `401`, and began planning a reinstall. No reinstall is called for. In a Claude Enterprise MCP tunnel on Docker Compose, a `request completed` line in the log of the stack's proxy, `mcp-proxy`, may show `401` in `status` before the member signs in to the connector, and this is normal. MCP servers behind a tunnel must require OAuth, and `status` carries the MCP server's response.

The next move is to finish the test. A member clicks **Connect** on the connector in their claude.ai connector settings, signs in, and asks Claude to use one of its tools. That call's line should show `200` or `202`. The allowance covers only the time before sign-in, so any other status for the call itself needs investigating.